# Pairing Session: Two System Prompts, Two Opposite Fixes in `ant`

*Mira and Jon are scripting Claude Managed Agents (beta) with `ant`, Anthropic's CLI for the Claude API.*

**Jon:** My new agent's system prompt is the literal string `@./prompts/researcher.txt`. I passed it with `--system` on `ant beta:agents create`.

**Mira:** That's a plain scalar flag, and `@path` can't be trusted on those. `--system` on `beta:agents` forwards whatever you typed, and so does `--content` on `beta:memory-stores:memories`. File substitution belongs to stdin bodies and structured flag values: a string starting with `@` becomes the file's contents, and you quote it. Move the field into the body:

```sh
ant beta:agents create --name "Researcher" --model '{id: claude-sonnet-5-6}' <<'YAML'
system: "@./prompts/researcher.txt"
YAML
```

**Jon:** So stdin always wins. I'll override the prompt for one session the same way, with `agent.system` in the body of `ant beta:sessions create`.

**Mira:** That one fails quietly too. Some nullable strings inside an object can't be filled from a file through stdin, and `agent.system` there is an example. The API would receive the path as text. Hand over the whole object as a flag:

```sh
--agent '{type: agent_with_overrides, id: ..., system: "@./prompt.txt"}'
```

**Jon:** A flag? You just moved me off flags.

**Mira:** Off a scalar one. `--agent` takes a structured value, so the reference inside it gets expanded. Replace `...` with the agent's ID.

**Jon:** And if a value should really start with an at-sign?

**Mira:** In a body or a structured flag, write `\@`, either without quotes or inside single quotes.